**Telling the two Claude credentials apart**

Cost, supervision and issuer show which credential a person is dealing with. If they paid, sit under a proctor, take the test through Pearson and receive the credential via Credly, they are in the Claude certification exam program, which runs separately from Claude Academy. If they paid nothing and passed the quizzes of a course on academy.claude.com, what they hold is an Academy completion badge.